**I'm putting together a cost estimate for Claude Opus 4.6. What's the per-token price, and does batching save anything on output or just on input?**

The base price of Claude Opus 4.6 is $5 per million input tokens and $25 per million output tokens, often written $5 / MTok and $25 / MTok. Batch API requests are discounted 50%, and the discount covers input and output alike. Batched work on this model therefore comes to $2.50 per million input tokens and $12.50 per million output tokens.

As an example, a workload with 10 million input tokens and 2 million output tokens costs $50 plus $50, or $100, at base prices. Sent through the Batch API, the same workload costs $50.